A freelance designer is about to quote a client for a product launch and asks a simple question: exactly which things need to be made, and which could be dropped if time runs short?

The client can answer from the brief produced by the campaign-plan skill in Anthropic's Marketing plugin. Its sixth section, Content Pieces Needed, lists every content asset required for the campaign. Each entry has four parts: the asset's name and type (blog post, email, social post, ad creative, landing page, and so on), a brief description of what it should contain, a priority, and a suggested timeline for creation.

Priority has two levels, must-have and nice-to-have. That split tells the designer which work is essential and which is optional, while the suggested timeline indicates when each item should be created.